# Code review: an error handler for Claude's thinking prefix check

A pull request adds recovery for the Claude API's 400 error raised when a thinking block fails the prefix check, meaning content before the block changed after Claude produced it. The service uses `claude-sonnet-5-5`, a model with preserved thinking. The submitted Python helper was:

```python
def is_prefix_failure(error_type, message):
    return error_type == "invalid_request_error"
```

**Comment 1: the test is too broad.** All 400 errors carry the type `invalid_request_error`, and this one supplies no `error.details.error_code`. Matching an error's text is normally discouraged, but here the `message` field is how code has to identify it. Use one phrase only, because the remainder can change:

```python
def is_prefix_failure(message):
    return "The block is bound to a different conversation" in message
```

**Comment 2: normal requests leave the behavior unset.** With `thinking.block_binding.prefix_mismatch_behavior` unset, failing thinking can reach Claude, and we would need to watch production traffic for it. Send the beta header `thinking-binding-controls-2026-08-01` and `"error"` on each request, which makes a failure a 400 on every model.

**Comment 3: the fallback is global.** Move only the affected conversation to `"drop_block"`, which drops the invalid thinking, and use it on all of that conversation's later requests. Save the choice with the conversation, since the API doesn't remember it between requests.

**Comment 4: the retry loops and logs nothing.** Resend one time and record each of these errors in the log. A repeat of the same error shows that the setting never reached the API. If it still asks for the `anthropic-beta` header, check whether a proxy or library stripped it. An error ending `block_binding: Extra inputs are not permitted` signals that too, or that thinking is off.